**Forecasts versus facts in a pipeline report**

Deal values held in a CRM (customer relationship management system) are forecasts, whereas invoices are facts. On that reasoning, a sample monthly pipeline report that draws its deal metrics from HubSpot turns on purpose to the books in QuickBooks for invoices paid in the period. The metric is named revenue realized, and it belongs to the "Monthly pipeline conversion" sample spec in the report-builder skill of Anthropic's Small Business plugin.